A denial leaves a security professional's access to generally available Claude models in place, and any tier that Anthropic did approve stays usable too. A second attempt becomes possible after seven days. It makes the most sense when circumstances have changed or the evidence is stronger than before. Two things are worth confirming first: the account used to apply, and the verification type, which is either business or individual. These are the rules for unapproved applicants to the Cyber Verification Program (CVP).